Get Compliance Settings (`GET /v1/organizations/compliance_settings`), a beta organization endpoint of the Claude API, accepts two optional headers. The first, `anthropic-version`, is a string. The second, `anthropic-beta`, is an array of AnthropicBeta values. Sending `efs-2026-10-01` in `anthropic-beta` gives the request the endpoint's beta features, which are additional parameters, accepted values and response fields.

```
anthropic-beta: efs-2026-10-01
```